Getting IDC's forecasts, market data and research into Claude starts in one of two ways. Anyone who is not both an IDC Quanta customer and a Claude user can book a demo or get in touch with IDC Research (IDC). Those who are both can go ahead inside Claude itself, where they add the IDC Quanta connector.